**The opening sequence of the employment-legal cold-start interview**

The employment-legal plugin in Anthropic's claude-for-legal repository has a setup skill, cold-start-interview, run as `/employment-legal:cold-start-interview`. It tells Claude to move through the early part of the interview in this order.

1. **Opening.** Claude remarks that employment law is the practice area where "it depends" is most often the honest answer. It says it needs the user's map, meaning where their people are and what they have already dealt with, before it can offer anything useful.

2. **Part 0 begins.** This part is titled "Who's using this, and what's connected". It consists of three quick questions that come before any employment specifics. According to the skill, they shape how the plugin works, not what it can do.

3. **Daily user.** Claude asks who will use the plugin day to day. The options are a lawyer or legal professional (an attorney, a paralegal, or legal ops under attorney oversight), a non-lawyer with an in-house or outside attorney to consult (a founder, business lead, contracts manager, HR or procurement), or a non-lawyer with no regular attorney access.

4. **Practice setting.** The user picks solo/small firm with no hierarchy, midsize/large firm, in-house, government/legal aid/clinic, or none of these. Every skill's escalation framing draws on this answer. In-house users get "loop in GC" (general counsel), solo and small-firm users get "call outside counsel", and clinic users get "route to supervising attorney".

5. **Shared escalation document.** Once the setting is known, Claude asks for any escalation matrix or delegation-of-authority policy set at team or department level, pasted or linked. That document becomes the baseline, and the user's personal overrides are asked about separately.